A recipe-costing agent for restaurant kitchens looks up supplier prices one ingredient at a time. The chef would like a remark ahead of every lookup, and the developer sees them only now and then.

These remarks are progress updates, short notes that Claude writes between tool calls. A system prompt can ask for one before each call. With the Python SDK and `claude-opus-5-5` on the Messages API, the relevant arguments to `client.beta.messages.create` are:

```python
thinking={"type": "adaptive", "display": "updates"},
betas=["thinking-display-updates-2026-08-18"],
system="Before each tool call, say what you found and what comes next.",
```

The `system` line requests the notes, while the beta display setting fills their thinking blocks with text that the app can show. A request is no guarantee: Claude can still skip an update or write a short remark as a text block, and the interface should allow for both.